An engineering vice president at a logistics company has watched a handful of developers succeed with Claude Code. He now has to think about adoption across the whole organization, and tips for individual prompts don't address that question. Anthropic's enterprise adoption guide is the Scaling agentic coding guide, a PDF titled "Scaling agentic coding across your organization". It is available at https://resources.anthropic.com/hubfs/Scaling%20agentic%20coding%20across%20your%20organization.pdf.

The guide is one of four published Anthropic resources whose patterns underlie the Claude Code prompt library, a page of copy-paste prompts tagged by task and role. The others are Common workflows, Best practices, and "How Anthropic teams use Claude Code". Of the four, this PDF is the one described as the enterprise adoption guide, which makes it the match for his role.